An engineering manager is comparing results across projects and needs every helper agent in Claude Code to run on a single model. His teams' agent definitions name different models, and Claude sometimes picks a model itself when it starts a helper. Editing dozens of definition files would solve only half of the problem.

By default, `CLAUDE_CODE_SUBAGENT_MODEL` supplies only a fallback: a model Claude passes at spawn time, or a `model` field in the agent's definition, beats it. Setting `CLAUDE_CODE_SUBAGENT_MODEL_FORCE` to `1` changes that order and forces one model onto subagents, agent team teammates, and workflow agents.

```bash
export CLAUDE_CODE_SUBAGENT_MODEL=haiku
export CLAUDE_CODE_SUBAGENT_MODEL_FORCE=1
claude
```

The force variable requires Claude Code v2.1.257 or later, so he confirms each developer's version before starting the comparison.